Yesterday a property-maintenance ticket router sent a new app name to Anthropic for approval, and today its developer notices that a redirect URI also needs fixing. She wonders whether to wait. The app was live on Linked billing, the Claude Platform OAuth beta feature that bills requests to linked customer organizations, and it now reads **In review**.

She can edit now. An app in **Testing**, **In review**, or **Not approved**, including a live app with a change under review, is edited on the **Settings** tab (redirect URIs) or **Appearance** tab (name, logo, homepage), followed by **Save changes**. The Claude Console asks for no confirmation, and the status stays the same. Anthropic then reviews the app as edited, replacing yesterday's submission.

One condition applies during review: the homepage and all non-local redirect URIs must already be on her organization's proven domains, or the Console refuses the change.